# How to Set Up Python for the Claude Cookbook Summarization Guide

These steps prepare a notebook for "Summarization with Claude", the Claude Cookbook guide of August 7, 2024, which uses the `anthropic` Python package. You need a Claude API key before you begin.

**1. Install the packages.** One notebook command covers all eight:

```python
%pip install anthropic pypdf pandas matplotlib numpy rouge-score nltk seaborn --quiet
```

**2. Create the client.** Pass your key to `anthropic.Anthropic`:

```python
import anthropic

api_key = "ANTHROPIC_API_KEY"  # Replace ANTHROPIC_API_KEY with your actual API key
client = anthropic.Anthropic(api_key=api_key)
```

To keep the key private, store it in a `.env` file and load that file, so the key is never typed into the code:

```python
from dotenv import load_dotenv
load_dotenv()
```

**3. Add a helper that reads the answer.** A response holds a list of blocks in `response.content`. Current Claude models may place a thinking block ahead of the answer, so `response.content[0]` is not a safe place to look. The helper gathers every block of type `"text"` and joins them:

```python
def get_text(response):
    text_blocks = [block.text for block in response.content if block.type == "text"]
    if not text_blocks:
        raise ValueError(
            f"No text block in response (stop_reason={response.stop_reason}); "
            "if stop_reason is 'max_tokens', raise max_tokens."
        )
    return "".join(text_blocks)
```

The `if not text_blocks` branch exists because a response can arrive with no text whatsoever, for instance when thinking consumed the entire `max_tokens` budget. The `ValueError` reports `response.stop_reason`, and when that value is `'max_tokens'` you should send the request again with a larger `max_tokens`.